**Q: How long should CLAUDE.md get under the productivity plugin's memory-management skill? Mine is starting to sprawl.**

The skill gives two figures. Its working-memory format targets about 50–80 lines in total and recommends tables for compactness. Separately, it says that the tiered lookup approach keeps `CLAUDE.md` lean at about 100 lines while supporting unlimited scale in `memory/`. Tiered lookup means checking `CLAUDE.md` first, searching `memory/glossary.md` next and asking the user last, so less common entries can live in the `memory/` directory and not in the working-memory file. Both numbers are approximate, and both come from Anthropic's memory-management skill in the anthropics/knowledge-work-plugins repository.